**Avoiding a mid-conversation change to `tools` with async calls**

Changing `tools` in the middle of a Claude API conversation affects both prompt caching and preserved thinking. This matters for async tools, on models that support them. Once the history holds a running result (a reply saying that a tool is still working) or a late result (output delivered later for an earlier call), each request needs one specific entry, even when all calls have finished. Include that entry, the wait tool, from the very first request, and repeat it whenever a request sends `tools`:

```json
{ "type": "wait_20261101", "name": "wait", "max_wait_seconds": 600 }
```